An operations engineer is testing a request against his company's work-tracking tool and wonders which address to call, which headers to send, and where he is supposed to paste the secret key.

The endpoint reference in the asana-api skill, part of the asana plugin in anthropics/claude-tag-plugins, settles all three. Every Asana REST API endpoint is rooted at `https://app.asana.com/api/1.0`. Each request carries `Authorization: Bearer ${ASANA_TOKEN}` and `Accept: application/json`, and write requests add `Content-Type: application/json`. Within that skill he does not need to paste a real token, because the runtime injects the value and a placeholder is fine.

```bash
curl "https://app.asana.com/api/1.0/users/me" \
  -H "Authorization: Bearer ${ASANA_TOKEN}" \
  -H "Accept: application/json"
```

This call is a read, so it omits `Content-Type`; a request that creates or updates something would include it.